The `advisor_tool_result` block of the Claude API advisor tool (beta) reports the tool's two optional caps in different places. Going past `max_uses`, the cap on advisor consultations per request, makes the block's `content` an error object:

```json
{"type": "advisor_tool_result_error", "error_code": "max_uses_exceeded"}
```

Reaching `max_tokens`, the bound on the advisor's thinking and text per call, is signaled another way: the result block carries `stop_reason: "max_tokens"`.